**Claude Code User and Developer roles in the Claude Console**

The Claude Code User role and the Developer role each give a person access to Claude Code on a Console account. Adding the user directly to the Console organization with one of these roles is all an admin needs to do. The user then runs this command inside Claude Code and selects the intended Console account:

```
/login
```

Do not try to create API keys manually in the Claude Code workspace.